Replacing the server certificate of an MCP tunnel on Claude Platform (research preview) needs no call to any API, because the certificate authority already in storage signs the replacement. The operator can choose the destination with `--output`, the new lifetime with `--cert-duration`, and a skip threshold with `--renew-before`. The command that performs this renewal is `setup renew-cert`, run from the `setup` binary in the `mcp-proxy` image.